System prompt instructions and `output_config.format` are the Claude Fable 5.2 replacements for two output-shaping methods in code from Claude Opus 4.5 or earlier. Instructions take over from assistant prefills, in which the request writes the start of the reply. `output_config.format` takes over from `output_format`, with these SDK spellings:

```text
Ruby        output_config.format_
Java, PHP   outputConfig.format
C#, Go      OutputConfig.Format
```

One exception applies. An organization that uses customer-managed encryption keys sends neither `output_format` nor `output_config.format`, and validates the JSON in its own code.